Batch API rates for Claude reflect a 50 percent discount for asynchronous processing. Input/output prices per million tokens are as follows.

- Claude Fable 5.2 and Mythos 5.2: $4/$20.
- Claude Fable 5.1, Mythos 5.1, Fable 5 and Mythos 5: $5/$25.
- Claude Opus 5.6 and 5.5: $2/$10.
- Claude Opus 5, 4.8, 4.7, 4.6 and 4.5: $2.50/$12.50.
- Claude Sonnet 5.6, 5.5 and 5: $1/$5.
- Claude Sonnet 4.6: $1.50/$7.50.
- Claude Haiku 4.5: $0.50/$2.50.

The Mythos models have limited availability.